**The user just asked my agent to file tickets in Linear, and the session has no Linear access. Can you show me working Python that adds it while keeping web search and fetch disabled?**

With the Claude Managed Agents session `idle`, declare the server under `mcp_servers` and reference it by name with an `mcp_toolset` entry in `tools`:

```python
client.beta.sessions.update(
    session.id,
    agent={
        "tools": [
            {
                "type": "agent_toolset_20260401",
                "default_config": {"permission_policy": {"type": "auto"}},
                "configs": [
                    {"name": "web_fetch", "enabled": False},
                    {"name": "web_search", "enabled": False},
                ],
            },
            {"type": "mcp_toolset", "mcp_server_name": "linear"},
        ],
        "mcp_servers": [{"type": "url", "name": "linear", "url": "https://mcp.linear.app/sse"}],
    },
)
```

Both arrays fully replace what the session had, so add any custom tools or other servers that you still need. The change applies to this session only. Vaults for MCP credentials can't be attached in an update, because `vault_ids` is accepted only at session creation.